The agency-weekly-check skill, included in PaidSync.ai's Google Ads and Meta Ads Skills plugin in the Claude marketplace, triages every client account in one pass and ranks the accounts. It is intended for an agency or for anyone running many ad accounts. The listing names three inputs: a weekly manager account export, the client targets sheet and a disapproved ads export.